**Q: People on my team keep saying "MCP" when we talk about hooking Claude up to our own stuff. What is it actually for?**

MCP is short for Model Context Protocol. Its purpose is to let language models like Claude interact with external tools and data sources, and it does that through standardized protocols, transports, and message formats. In practice there are MCP clients and MCP servers that exchange JSON messages. A transport is the channel carrying those messages, such as STDIO (standard input/output streams) or StreamableHTTP. Anthropic's Claude Academy course "Model Context Protocol: Advanced topics" explains how these pieces are implemented, for engineers who already have a basic understanding of MCP servers and clients.